How would a platform learn that Anthropic withdrew or declined zero data retention (ZDR) for an end customer it had marked as eligible? Not reliably from failed requests, since the ZDR workspace might go on answering that customer without raising an error. The platform needs a recurring, scheduled check of the customer's status. That check reads `programs.efs.status`, the field ZDR has in common with Enterprise Frontier Safeguards (EFS), although the status doesn't show every refusal.